**`context: fork` in Claude Code skills**

`context: fork` is a setting in the YAML frontmatter of a Claude Code skill's `SKILL.md` file. It makes the skill run in its own subagent context. The `deploy` skill below uses it on task content, meaning step-by-step instructions for a specific action, together with `disable-model-invocation: true`, a separate field that stops Claude from triggering the skill automatically.

```yaml
---
name: deploy
description: Deploy the application to production
context: fork
disable-model-invocation: true
---
```